**Q: I only have a Datadog API key so far, no application key. I assume that means I can't even test whether the key works?**

You can test it. The endpoint reference of the `datadog-api` skill, in Anthropic's claude-tag-plugins repository, lists `GET /api/v1/validate` as the call that validates `DD-API-KEY`. It does not require an application key, and it returns `{"valid": true}`.

```bash
curl "https://api.datadoghq.com/api/v1/validate" \
  -H "DD-API-KEY: ${DD_API_KEY}"
```

That host is for Datadog's US1 site. Two other calls sit in the same "Validation & org" group. `GET /api/v1/org` returns your organization's settings and ID. `GET /api/v2/api_keys` lists API keys, and it requires an admin application key.